**`kubectl` said `deleted` for my Claude Managed Agents sandbox pod (self-hosted), so it's dead, yes? Should I add `--force` next time to be sure?**

No on both counts. The word `deleted` appears before the pod has actually stopped, and the old pod can go on running until the `kubectl delete pod` command returns. Wait for that return rather than trusting the message.

As for `--force`, leave it off. It removes the pod from view without stopping it, so the code can continue while you can no longer see the pod.

Also be aware that on Kubernetes a replacement pod can start after the delete. Pausing the session's own agent beforehand matters here, since otherwise a new sandbox can repeat the tool call.